Installers use a rooftop solar design assistant whose shading simulation takes minutes. As a workaround, the developer made the tool return a job number at once and added a second, home-made tool for checking on the job.

Async tools on the Messages API cover this case for custom tools, with two pieces:

1. Declare the wait tool in `tools`. The model calls it when it has nothing to do or say until a result arrives, and the application answers it.
2. Answer the simulation call with a `tool_result` block whose `status` is `"running"`, which leaves the call open.

When the simulation finishes, the app sends another `tool_result` block with the outcome. Only select models support the feature, and the list depends on the platform. Claude Opus 5.6, for example, is supported on the Claude API but isn't listed for Amazon Bedrock.